**Anthropic's CMEK service account for Google Cloud KMS**

```text
anthropic-cmek-client-us@gcp-anthropic-cmek-clients.iam.gserviceaccount.com
```

This address identifies the Anthropic service account that receives access to a Google Cloud KMS key for customer-managed encryption keys (CMEK). It is the principal named in the key's grant for Claude Platform, Claude Enterprise, and Claude Models on Google Cloud (Anthropic managed). Use only this address, and never one that arrives by email or chat.